**Q: I'm new to this field. Why would child welfare social workers need AI help in the first place? What problem was Binti trying to fix?**

The problem was administrative burden. Anthropic's case study on Binti, a child welfare technology company that uses Claude, says social workers often spend half or more of their time on administrative tasks instead of directly with children and families, amid a nationwide shortage of social workers. It says turnover is worsened by staff frustration with outdated tools such as 70-column Excel spreadsheets, paper forms, sticky notes and 20-year-old legacy government systems. The results it names are vital information slipping through the cracks, burnt-out social workers and suboptimal outcomes for children.